Project files in Claude should be cleaned up regularly, with files that are no longer actively used removed from the project. Doing so helps maximize the space available in the context window, the amount of information Claude can work with in a single chat. It also helps optimize usage limits, which govern how much a person can interact with Claude over a period of time.